An existing Compliance Access Key with the `read:compliance_user_data` scope could return one more kind of transcript starting September 18, 2026. The local session endpoints of the Compliance API began including it on that date, in beta, for Claude Enterprise organizations. The transcripts came from Claude in Chrome sessions, identified by the `product_surface` value `claude_in_chrome`.